Deciding which parts of a COBOL system can be moved safely depends on a few signals that AI can read once the codebase is mapped. Isolation marks a component as suited to early modernization on its own, and tight coupling with other modules can raise the risk. Logic that appears in more than one place suggests a chance to refactor, and recording technical debt in advance keeps it from becoming a migration surprise. Anthropic's article on COBOL modernization names this assessment risk analysis and opportunity mapping.